Chainguard, a software supply chain security product labeled "Powered by Claude," is available for purchase through Claude Marketplace. Customers who are eligible can put a portion of their Anthropic commitment toward buying it. The option depends on eligibility, and the listing directs interested organizations to contact the team to find the right path for them.